**`inference_geo` on a Managed Agents agent**

`inference_geo` is a field of the `model` object in Claude Managed Agents. It pins the geography that serves the agent's model requests, and it accepts two values: `"us"` or `"global"`. The setting is available on models that support geographic inference pinning. An agent on Claude Opus 5.6 pinned to `"us"` has this `model` value:

```json
{"id": "claude-opus-5-6", "inference_geo": "us"}
```